**Q: We've had `web_fetch_20250910` in our Claude API requests for ages, and I assumed it was the only version. Am I missing anything?**

You are on the basic version, and three newer ones exist. The web fetch tool's four versions are:

* `web_fetch_20250910`: basic fetch.
* `web_fetch_20260209`: dynamic filtering only.
* `web_fetch_20260309`: dynamic filtering and cache bypass.
* `web_fetch_20260318`: the latest, which supports dynamic filtering and adds response inclusion control for agentic workflows.

Dynamic filtering means Claude writes and runs code to trim fetched content before it enters the context window, and it is available with Claude 4.6 and later models and Claude Mythos Preview. The version goes in the tool's `type` field:

```json
{"type": "web_fetch_20260318", "name": "web_fetch"}
```